Toolset-wide defaults and per-tool settings for a Claude Managed Agents agent are configured in one tool entry. Defaults, for example the permission policy, go in `DefaultConfig`; settings for a single tool, for example whether `web_search` is enabled, go in `Configs`. In the Anthropic Go SDK both fields belong to `anthropic.BetaManagedAgentsAgentToolset20260401Params`, the agent toolset, which is attached to the `Tools` list of `anthropic.BetaAgentNewParams` through the union field `OfAgentToolset20260401`.

```go
toolset := &anthropic.BetaManagedAgentsAgentToolset20260401Params{
    DefaultConfig: defaults, // anthropic.BetaManagedAgentsAgentToolsetDefaultConfigParams
    Configs:       configs,  // []anthropic.BetaManagedAgentsAgentToolConfigParamsUnion
}
tools := []anthropic.BetaAgentNewParamsToolUnion{{OfAgentToolset20260401: toolset}}
```